In a brief written by /alts-brief, the alternative-investments skill in Anthropic's Claude for Financial Advisors plugin, each link that a platform read returned under `sources:` goes whole into that platform's entry in the Sources line, the list of platforms and read statuses above the position table. The link follows the status, whatever the status was. That entry is the brief's one place for the link, so there is never a separate list of links under the table or anywhere else. A platform's disclaimer appears only as a link in the same entry.